A down round can be marked in the digest's deal table with a small red text tag, "(↓ down)", placed beside the amount; colored cell fills are not allowed. The table's fills are all neutral: white text on a near-black `1A1A1A` header row, then body rows that alternate very light gray `F5F5F5` with white `FFFFFF`. This styling applies to the Top Deals table on the PowerPoint slide generated by S&P Global's funding-digest skill in the anthropics/financial-services repository.